In a text adventure game, the developer wants a scene hint to last for one narrator reply. The first attempt flags the player's message as temporary; the second moves the flag to a system message but uses a guessed value. The Claude API rejects each in turn:

```text
messages.3.clear_at: clear_at is only permitted on role 'system' messages
messages.3.clear_at: Input should be 'next_user_message' or 'never'
```

The `clear_at` field, in beta behind the `mid-conversation-system-clear-at-2026-08-21` header, is valid only on `role: "system"` messages and takes exactly two values. `"never"`, the default, shows the text to the model on every request that includes it. `"next_user_message"` makes the message turn-scoped, so it stops reaching the model once a later user message exists.

The hint belongs right after the player's turn:

```json
{
  "role": "system",
  "clear_at": "next_user_message",
  "content": "Mention the locked cellar door in this reply."
}
```